A code-specific branch is how a Claude API SDK handler (latest version) gains support for one more error code. It matches the class or constant named after that code and must sit ahead of every broader branch, such as one for an HTTP status. Two references supply the names: the doc comment of the method being called lists the class or constant for each code that the method can return, and `ErrorDetails` in the API reference gives the complete list of codes.